A user researcher distrusts summaries. When hundreds of comments are boiled down to a page, he worries that something important disappears and that nobody can check what a user originally wrote.

Justin Dorfman, Open Source Community Manager at the code intelligence company Sourcegraph, spoke to both worries in Anthropic's Claude Enterprise case study. On coverage, he said, "With Claude, we can condense data down to make sure we're not missing anything." On traceability, he said it gave teams "a high-level view while still allowing us to link directly to specific feedback sources." A reader could therefore take in the overview and still reach an individual piece of feedback. Dorfman said this made the work more strategic and enabled teams to create higher impact work. The only model version he named, in discussing future plans, was Claude 3.5 Sonnet.